Priya shares a build workstation with a small team and thinks a month of old Claude Code conversations is more than anyone needs. She had been deleting files by hand every few weeks.

Claude Code has a setting for this: `cleanupPeriodDays` sets how many days it keeps session transcripts and other application data before deleting them. The value is a whole number of days, the minimum is `1`, and the default is `30`. Priya can put the key in any settings file: her user file `~/.claude/settings.json`, the project's `.claude/settings.json`, the local `.claude/settings.local.json`, or the managed settings an organization deploys. To keep twenty days:

```json
{
  "cleanupPeriodDays": 20
}
```

Deletion happens in a background sweep that Claude Code sometimes delays or skips, so some files can outlast the twenty days.